**Q: Writing types for a Claude Admin API client. Does the POST that sets workspace rate limits need its own response model?**

You can reuse the type for one item of the workspace list endpoint's `data` array. The Rate Limits API answers with the updated group's entry, whose `type` is `workspace_rate_limit`, with fields such as `workspace_id`, `rate_limit_id`, `group`, `models` and `limits`.

Its `limits` shows the overrides the workspace holds on that group after the change. Suppose the workspace overrode requests and input tokens per minute, and you set the first to 2,000 and cleared the second. Then `limits` is:

```json
[{ "type": "requests_per_minute", "value": 2000, "org_limit": 4000, "source": { "type": "workspace" } }]
```

A cleared limiter type is left out, and the array is empty once no override remains, so your parser should accept zero items.